Marta administers Claude Enterprise for a market research agency. An analyst delegated a long research job to Claude last week, and Marta wants to read back what happened in that session. She opened the organization's activity records, searched by the analyst's name and date, and found no trace of the task.

The records aren't broken. The task ran in Claude Cowork, the feature that lets users hand multi-step work to Claude. Claude's audit logs record only the events listed in the "Access audit logs" article, and Claude Cowork activity is not among them, so searching there will not turn up a Cowork session.

For Claude Cowork session transcripts, the tool to use is the Compliance API. Marta should retrieve the transcript through it and use the audit logs for the events they do list.